Marta runs a small ceramics studio and needs a website. Her complaint about her earlier attempts is that every draft looked like a machine had produced it, with nothing tying it to her pots or her workshop. She asks a friend whether anything for Claude addresses that exact problem.

Her friend points her to Human Design, a plugin listed in the Claude plugin marketplace at claude.com/marketplace/plugins/human-design. Its listing states the purpose as "Interfaces that look made by a person for the product, not generated," which matches what Marta is missing. To get it, she opens that marketplace page and uses the "Add to Claude" link, which opens in a new tab. The listing shows one included item, a skill named human-design.